**When the self-hosted Agent Proxy removes `Authorization`**

The `Authorization` header that a Claude Code session sends is removed by the self-hosted Agent Proxy in these cases:

* On plain HTTP
* On requests to `anthropic.com`, `claude.ai`, `claude.com`, and their subdomains, apart from `api.anthropic.com`
* On requests to github.com, its subdomains, and the hosts GitHub uses for user content and its container registry
* By default, on requests to which the proxy adds a saved credential

Stripping the header in the proxy's settings removes it from every decrypted request as well.